**So I just connected Kit to Claude and I'm curious, beyond writing emails, what kinds of things can Claude actually make inside my Kit account?**

Ten creation tools appear in the Kit MCP's listing, and they reach well past email copy. On the email side there are `create_broadcast`, `create_sequence`, `create_sequence_email` and `create_snippet`. For audience data there are `create_subscriber`, `create_tag` and `create_custom_field`. The remaining three are `create_landing_page`, `create_product` and `create_webhook`. So through the Kit MCP, Claude can set up a landing page, a product or a webhook in Kit as well as a broadcast or a sequence.